The cloud-side preparation for customer-owned storage on Amazon S3 comes ahead of connecting anything in the Claude Console. This feature of the Enterprise Frontier Safeguards beta keeps a workspace's Sealed Safety Data in your bucket, and it needs three pieces of work in your own cloud account:

1. Update your cloud organization's policies so that select external accounts are allowed access.
2. Create the bucket together with its encryption key.
3. Create the roles through which Anthropic gets access to the bucket.

Connecting and testing the bucket follows as the fourth step.